**Writing a `headersHelper` script for Claude Code**

*First time writing one of these header scripts for an MCP server. Do I print `Name: value` lines like curl uses? Anything else to watch for?*

Print JSON instead. A `headersHelper`, the command Claude Code runs to generate headers when connecting to an MCP server, must write one JSON object to stdout with string keys and string values:

```json
{"Authorization": "Bearer your-token"}
```

Claude Code executes the command in a shell and abandons it after 10 seconds, so fetching the credential has to finish within that limit. Avoid relative paths too. The working directory is chosen according to where the server was configured, so reference the script by absolute path, such as `/opt/bin/get-mcp-auth-headers.sh`, or place it on `PATH`.